If a Slack channel called `incoming-leads` unexpectedly picks up the bundle or environment meant for incident channels such as `inc-1234`, look at the name pattern. `inc*` matches both names, because `*` covers any run of characters right after `inc`. Adding the hyphen gives `inc-*`, which still matches `inc-1234` and leaves `incoming-leads` out. In Claude Tag, the practice to follow is including the separator whenever you write a prefix pattern for a channel rule.